**Q: First time writing up a latency investigation for our Claude API service. What structure should the report have?**

Use six sections, and keep them in this order:

1. **Today's speed**, taken from logs, or marked "not measured yet". A timed run measures it beside each change.
2. **Results**.
3. **What was assumed**.
4. **Where the time goes**.
5. **What was tried**, covering the options you looked at and what happened with each.
6. **What's left, and the next step**.

The order is the fixed part, and the rest is flexible. A report file suits any outcome that involves tables. If you tested only one change, a short before-and-after is the better form, and a simple question needs only a paragraph.